**`thread_already_continued` (400)**

`thread_already_continued` is the `error_code` for a second attempt to continue the same response in a message thread, a beta feature of the Claude Messages API (header `message-threads-2026-08-12`) that stores a conversation on the server. Each response `id` can be continued once, so reuse returns a 400 error. Continue from the thread's latest response `id` instead. If the client never received that latest response, replay: send the full conversation in a new create request.